# Decision Guide: Which Access Level for a Claude Artifact?

An access level sets what a person can do with a Claude artifact that you share. Start from what the person needs.

**They need to read it: choose Viewer.** A Viewer opens the artifact and reads its comments. On most artifacts, Viewers in your organization can also download any files the artifact offers. Viewer doesn't keep a doc's content inside Claude: most shared docs can be exported as Word, PDF, Markdown, HTML or plain text, and people invited from outside your organization can do that too.

**They need to give feedback: choose Commenter.** This level has everything in Viewer, plus adding comments and downloading any files the artifact offers.

**They need to update the data but not the artifact: choose Contributor.** The level exists only on Team and Enterprise plans, and only for artifacts that store shared data.

**They need to modify the artifact: choose Editor.** An Editor has everything in Commenter and can make changes.

One combination overrides what the levels suggest. On Team and Enterprise plans, suppose an artifact allows Contributors to upload files and is also shared with "Anyone with the link." Almost anyone signed in to your organization who has the link can then upload, even people you added as Viewer or Commenter. Outsiders are treated differently: people outside your organization can neither upload as Contributors nor open the files that Contributors upload.